To see order volume broken down by day of the week and hour, a user of Anthropic's Data Analyst plugin (from the knowledge-work-plugins repository) can type a single line:

```
/create-viz Query the orders table and create a heatmap of order volume by day-of-week and hour
```

In that request the orders table is the data source and the heatmap is the chart type. It follows the general usage pattern of the create-viz skill, which creates visualizations with Python:

```
/create-viz <data source> [chart type] [additional instructions]
```